Divya Mehta is the founding product manager of Hebbia, an AI platform for institutional finance. Commenting on Claude Fable 5's gains in Hebbia's testing, in a claude.com article dated July 13, 2026, she said: "It comes down to two seemingly fundamental qualities: the ability to find the right information from a dense data set, and then synthesize it correctly." She added that these capabilities have massive impact in finance and research workflows.